**Fixed Anthropic addresses and the exceptions to them**

Anthropic's fixed IP addresses, used for outbound and inbound connections, don't change without notice. That assurance doesn't extend to all Anthropic traffic. Claude's hosted browser uses the addresses under `Claude-Agent` at claude.com/.well-known/sail, and those can change over time. Some calls on Claude Platform on AWS, and on some other clouds and regions, come from unlisted addresses that can change as well.